**Q: Does Claude Code have any sandboxing for shell commands, and is there a way to shut off the route around it?**

Claude Code 2.0.24 released a sandbox mode for the BashTool, the tool that runs bash commands, and that release covered Linux and Mac. The route around the sandbox is dangerouslyDisableSandbox, which Anthropic's changelog calls an "escape hatch". Claude Code 2.0.30 added a sandbox setting named `allowUnsandboxedCommands` to disable that escape hatch at policy level. The two pieces therefore came in separate versions: the Linux and Mac sandbox in 2.0.24, and the policy-level control over dangerouslyDisableSandbox in 2.0.30.